Keeping live data unchanged while an edit is being proposed is the job of the staged-change contract in the commerce-agents merchant agent (GitHub repository anthropics/commerce-agents). A listing edit, price change, inventory action, promotion or campaign is first recorded as a staged change by `stage_listing_update`, `stage_price_update`, `stage_inventory_action`, `stage_promotion` or `stage_campaign`. The agent gets back the staged record with a note, and a `change_update` event goes out. The write to the platform happens only in a later step, through the tool `apply_change`.